Dropping one tool from a Claude Managed Agents agent that has four means sending the three that remain, because the list in the update stands in for the stored list completely. Sending only the unwanted tool, or only a new one, would leave the agent with that single entry. To remove them all, send `[]` or `null`; to leave them untouched, omit the field from `POST /v1/agents/{id}`. The same handling covers all three array fields of an agent: `tools`, `mcp_servers` and `skills`.